**How do I see which workspaces a telemetry destination has on its list, and how do I add or drop one?**

In the Claude API's beta Organization endpoints, a telemetry destination is an OpenTelemetry destination registered for the organization, and three calls handle its workspace list:

```
GET    /v1/organizations/telemetry_destinations/{destination_id}/workspaces
POST   /v1/organizations/telemetry_destinations/{destination_id}/workspaces/{workspace_id}
DELETE /v1/organizations/telemetry_destinations/{destination_id}/workspaces/{workspace_id}
```

The `GET` returns the workspaces on the destination's list, with the newest entry first. The `POST` adds one workspace to the list, and the `DELETE` removes one. Both of those calls name the workspace by `workspace_id` in the path, so each request acts on a single workspace.